**Worked Example: Canceling Standup Dates and Closing a Running Call**

A team on Zoom's Pro plan holds a recurring daily standup. Its script has two jobs: drop several holiday dates from the series, and close a call that is still running. The approach below follows the meeting-automation guide in the partner-built Zoom plugin for Claude, from the anthropics/knowledge-work-plugins repository.

The series itself should survive, so the script removes occurrences, meaning individual instances of the recurring meeting. The guide does this with a DELETE to the endpoint that also deletes whole meetings, with `occurrence_id` added to the query string:

```javascript
async function deleteOccurrence(meetingId, occurrenceId) {
  await axios.delete(
    `https://api.zoom.us/v2/meetings/${meetingId}?occurrence_id=${occurrenceId}`,
    { headers: { 'Authorization': `Bearer ${accessToken}` }}
  );
}
```

Closing the running call takes a different kind of request. A live meeting is ended by a PUT, not a DELETE, sent to `https://api.zoom.us/v2/meetings/{meetingId}/status` with the body `{ action: 'end' }` and a Bearer access token.

Since the script sends a batch of requests, pacing comes next. The guide sorts Zoom API calls into Light and Heavy categories. For this team's Pro plan it lists 30 per second for Light and 10 per second for Heavy. A Business+ account would have 80 and 40 per second respectively.

The guide's limiter, built with the JavaScript `bottleneck` library, looks like this:

```javascript
const Bottleneck = require('bottleneck');

const limiter = new Bottleneck({
  minTime: 100,  // 10 requests per second max
  maxConcurrent: 5
});
```

With `minTime: 100`, no more than 10 requests go out each second, which does not exceed either Pro figure. The second option, `maxConcurrent`, has the value 5.